**Entering the environment key while sharing a screen**

Olu is walking a new colleague through setting up a Claude Code self-hosted runner on a Linux machine, with his terminal shared on a video call. He plans to pause the share when the environment key comes up, because he doesn't want it displayed as he pastes it.

On macOS and Linux, the setup command hides it for him when run with no arguments:

```bash
claude self-hosted-runner setup
```

Claude Code 2.1.332 (November 25, 2026) changed this command, when given no arguments on those two systems, to ask for the environment key in the terminal before Claude starts and to hide the key as it is pasted. Olu should therefore have the key ready at the very beginning. He can confirm with `claude --version` that the machine runs 2.1.332 or later.